An IT administrator, Farah, is rolling out Claude Code with sandboxing for shell commands. During review she learns that there is an escape hatch for running a command outside the sandbox. Her rollout email currently just asks developers not to use it, which she knows is not enforcement.

The `allowUnsandboxedCommands` sandbox setting is the control she needs. Claude Code 2.0.30, released October 30, 2025, added it to disable the dangerouslyDisableSandbox escape hatch at policy level. With it, Farah closes the hatch through configuration instead of relying on each developer's restraint.

Sandbox mode for Claude Code's Bash tool had been released for Linux and Mac shortly before, in 2.0.24 (October 20, 2025). Because `allowUnsandboxedCommands` arrived later, she verifies that machines run 2.0.30 or newer using `claude --version`.